Kofi is letting Zoom write recordings into his company's S3 bucket and must choose between entering an AWS access key and setting up a role.

For Zoom Video SDK BYOS (Bring Your Own Storage), the BYOS guide in the Zoom plugin of Anthropic's knowledge-work-plugins repository recommends Cross Account Access over access keys when possible; it labels access keys the simpler option and Cross Account Access the more secure one. It also says to set the External ID to your Zoom account ID, which prevents the confused deputy problem. The External ID goes in the IAM role's trust relationship:

```json
{
  "Version": "2012-10-17",
  "Statement": [
    {
      "Effect": "Allow",
      "Principal": { "AWS": "Zoom_ARN" },
      "Action": "sts:AssumeRole",
      "Condition": {
        "StringEquals": { "sts:ExternalId": "YOUR_ZOOM_ACCOUNT_ID" }
      }
    }
  ]
}
```

Kofi finds his Zoom account ID in the help text below the ARN field, or through the Get Account Settings API.